# Worked example: removing an environment on Google Cloud (Anthropic managed)

A developer runs Managed Agents work through Google Cloud (Anthropic managed) and has a test environment that is no longer needed. Its ID is `env_011CZkZ9X2dpNyB7HsEFoRfW`. The beta Delete Environment endpoint removes it.

The ID is the value of the endpoint's single path parameter, the string `environment_id`, so the developer stores it in a variable that will end the URL:

```bash
ENVIRONMENT_ID=env_011CZkZ9X2dpNyB7HsEFoRfW
```

With `ANTHROPIC_GOOGLE_CLOUD_PROJECT` and `ANTHROPIC_GOOGLE_CLOUD_WORKSPACE_ID` already set, the request is:

```bash
curl https://claude.googleapis.com/v1/projects/$ANTHROPIC_GOOGLE_CLOUD_PROJECT/locations/global/workspaces/$ANTHROPIC_GOOGLE_CLOUD_WORKSPACE_ID/invoke/v1/environments/$ENVIRONMENT_ID \
    -X DELETE \
    -H 'anthropic-version: 2026-10-21' \
    -H 'anthropic-beta: managed-agents-2026-04-01' \
    -H "Authorization: Bearer $(gcloud auth application-default print-access-token)"
```

Read from left to right, the URL gives the host `claude.googleapis.com`, the project, the location `global`, the workspace, and then `invoke` followed by the endpoint's ordinary path, `/v1/environments/{environment_id}`. For authentication, the shell runs `gcloud auth application-default print-access-token` and inserts its output as the bearer token. The remaining two headers pair the API version `2026-10-21` with the Managed Agents beta value `managed-agents-2026-04-01`. The curl requests for the Claude API and for Claude Platform on AWS send the same pair.

When the call succeeds, the confirmation has `type` set to `"environment_deleted"` and lists the identifier under two names. The developer records the one in `environment_id`. The other, `id`, always holds the same value but is deprecated, so the developer's script does not read it.